**Q: My skill has deeply nested folders, and a few file names contain spaces. Will that cause trouble once the skill is served from our MCP server through a directory connector?**

It can. Anthropic scans skills from directory connectors, and from custom connectors in Enterprise organizations with security scanning turned on. In a scanned skill, each file path is limited to 400 bytes and 10 segments, and the skill's own folder counts toward those limits. Use letters, digits, `.`, `-`, and `_` in paths.

Spaces aren't in that set, so rename a file like `tax form.md` to `tax-form.md`, and flatten any folder tree that runs past 10 segments. Update the entry's `resources` and the relative paths in `SKILL.md` to match.